**Model version pinning for team deployments on Agent Platform**

Model version pinning ties a Claude Code alias such as `sonnet` or `opus` to one specific model ID. It is the recommended practice when Claude Code is rolled out to multiple users on Google Cloud's Agent Platform, formerly Vertex AI. An unpinned alias resolves to the default that is built into Claude Code for Agent Platform. That built-in default has two weaknesses: it can trail the newest model release, and the Google Cloud project may not have it enabled yet.